Users who build apps on Base44 have two ways to end up working with Claude. They can pick the model themselves, which many do according to Anthropic's case study, or they can leave the choice to the platform. The automatic option is called smart routing, and it uses Claude for beginning new apps and refining interfaces while leaving users fully able to override its defaults.